**I saved `claude-fable-5-1` in Claude Code. Will it stay pinned?**

*I thought a full model ID in my settings never gets touched.*

That depends on your account and on where the setting lives. On Pro, Max, Ultra, Team, and Enterprise plans, `claude-fable-5-1` saved in your user settings moves to the `fable` alias. On Team and Enterprise the move waits for organization settings, so it may come later or never. Once moved, your sessions begin at Fable 5.2's default effort, unless you have set an effort level for that model. The value stays `claude-fable-5-1` for Console accounts, for third-party providers, and wherever it is saved in project, local, or managed settings.